**Worked example: one developer, one premium seat, one admin**

Consider a company on a Claude Team or Enterprise plan, using the features Anthropic announced on August 20, 2025. An admin looks at a developer's role and requirements and has two seat types to pick from, standard or premium. The admin picks premium, because that seat covers both Claude and Claude Code, Anthropic's coding agent, for the whole development lifecycle.

*The developer's side.* The developer's work follows the two example workflows that Anthropic gave. Facing an unfamiliar framework, the developer researches it through interactive chats with Claude and then implements production-ready code with Claude Code in the terminal. Facing a design decision, the developer explores architectural approaches and weighs their trade-offs in a Claude conversation, then switches to Claude Code to build the chosen architecture.

*The rules the developer works under.* The admin uses managed policy settings, which deploy and enforce settings across all Claude Code users so that they match the company's internal policies. Those settings include tool permissions, file access restrictions and MCP server configurations. Because they apply to every Claude Code user, this developer is covered along with the others.

*What the admin can see.* Usage analytics let the admin view Claude Code analytics inside Claude. The metrics include lines of code accepted, the suggestion accept rate and usage patterns.